**`zoom-rtms` and `scribe` in the Zoom plugin**

`zoom-rtms` and `scribe` are two skills that the Zoom plugin's `zoom-general` skill assigns to media work. `zoom-rtms` is the route for accessing live audio, video and transcripts from Zoom meetings. `scribe` is the route for transcribing uploaded or stored media with AI Services Scribe. Both pairings appear in the "Choose Your Path" table of `zoom-general`, part of the partner-built Zoom plugin in Anthropic's knowledge-work-plugins repository.